**Q: New to Claude Cowork. Should I be collecting good prompts, or is there a better place to start?**

Daniel Jacobson, Director of Product Management for Developer Products at HubSpot, gave "build skills, not prompts" as the first of three pieces of advice for teams getting started with Claude Cowork. A skill here is a reusable setup for a repeatable task, such as Jacobson's memo-writer skill, which captures Jacobson's voice and decision frameworks so they need not be re-prompted each time. Jacobson said the first memo requested from Claude came out generic, while the hundredth, written with that skill, was 70% there. Jacobson summarized the reasoning this way: "Skills compound. Prompts don't."